**I moved my plugin to a new GitHub repo. Where's the setting to update the repository on my Anthropic directory submission?**

There isn't one. After you submit, a submission's repository and folder are fixed. To list the plugin from a different repository, or from a different folder in the same repository, create a new submission: open the developer portal at claude.ai/directory/manage, select **Submit new**, and choose **Plugin bundle**.

You may be thinking of the **Tracked branch or tag** field on the **Settings** tab. That one is editable unless the plugin is with a reviewer, but it only changes which branch or tag the directory checks. The new submission counts toward your organization's limit of 10 in any 24-hour period.